Claude Duet follows the Claude Managed Agents design when it works in a connected app. Claude Managed Agents is the infrastructure Anthropic builds and operates for businesses running agents in production. Under this design, credentials the agent uses for the user, such as a sign-in token for a connected service, never enter the machine where the agent works. A placeholder for the credential sits there instead, and a proxy outside that machine puts in the real value only as a request is made.